`admin_access`, nested in `enforcement` in responses from the Claude Admin API's IP allowlist endpoints (beta), shows where admins or owners can open the settings page to repair a bad write while the allowlist is on:

```json
"enforcement": {
  "type": "enabled",
  "admin_access": { "type": "any_address" }
}
```

With `any_address`, they can open it from anywhere if the page is available to the organization. Test this from outside the list before depending on it. With `listed_addresses_only`, they need a listed address. Separately, a credential that can replace the list can fix it from an address still listed. Contact Anthropic support if neither works.